The new CA's fingerprint sometimes belongs on the expected list in a Claude Enterprise MCP tunnel leak check even though you returned to the old certificate authority (CA). Include it if a proxy might still serve a certificate issued by the new CA. Proxies running on an added host count toward this condition. The Owner later compares the list with **Certificates** on the tunnel's page.